Someone on Claude's Free plan can't set up the feature that teaches Claude a brand's colors, type and components for decks, designs and prototypes. It takes a Pro, Max, Ultra, Team or Enterprise plan, and on each of those it is still in beta. The feature with these plan limits is design systems, Claude's reusable record of a company's design decisions.